The `/v1/environments` endpoint of Claude Managed Agents (beta `managed-agents-2026-04-01`) accepts a `POST` that creates an environment. Two fields go in the body: `name` and `config`. In the body below, `config` has the type `cloud` and contains a `networking` object of type `limited`, with both of its allow flags set to true.

```json
{
  "name": "my-dev-env",
  "config": {
    "type": "cloud",
    "networking": { "type": "limited", "allow_package_managers": true, "allow_mcp_servers": true }
  }
}
```